On Amazon Bedrock, multiagent orchestration in Claude Managed Agents, where one agent coordinates with others inside a session, has beta status for all models. It comes with a limit: the agent's `multiagent` block takes only the `coordinator` type. The `multiagent_20261001` type isn't available, and neither are advisor models, the models consulted mid-turn for guidance. A Bedrock agent can delegate to subagents that you list, but a `coordinator` agent can't start workflow runs or define subagents itself.